A recruiting platform tidies candidates' Word résumés with Claude. Usually that means fixing a date or a heading, but now and then an agency wants every edit shown as a tracked change. The developer does not want the lengthy revision-markup instructions loaded for every small fix.

Agent Skills address this with the conditional details pattern. The Skill's main file, `SKILL.md`, shows the basic content inline and links out to advanced material:

```markdown
# DOCX Processing

## Creating documents

Use docx-js for new documents. See [DOCX-JS.md](DOCX-JS.md).

## Editing documents

For simple edits, modify the XML directly.

**For tracked changes**: See [REDLINING.md](REDLINING.md)
**For OOXML details**: See [OOXML.md](OOXML.md)
```

The one-line instruction covers the everyday date fix. Claude reads `REDLINING.md` or `OOXML.md` only when the user needs those features, so the agency's tracked-change request brings in `REDLINING.md` and the routine jobs do not.